Farid is designing a table in a climbing gym chain's admin portal to show the keys that can read the company's Claude Enterprise data. His mockup has a "reveal secret" button and assumes that old keys disappear.

The `api_keys` array in the Compliance API's effective organization settings response (`GET /v1/compliance/organizations/{org_uuid}/settings`) supplies the columns:

```json
{
  "type": "compliance_api_key",
  "id": "apikey_01Hx7k2mP9nQ4rS6tU8vW0xY",
  "name": "Compliance Export Key",
  "scopes": ["read:compliance_activities", "read:compliance_org_data"],
  "is_active": true,
  "created_at": "2026-03-14T09:30:00Z",
  "created_by_id": "user_01Jz3a4bC5dE6fG7hI8jK9lM",
  "expires_at": null
}
```

The mockup needs three corrections. The button has to go, since a Compliance Access Key's secret value is never returned. Deactivated keys stay in the list with `is_active: false` so that past access can be reviewed, which calls for a status column. The creator column must handle an empty case, because `created_by_id` is either the creating user's ID or `null`.